Anthropic CLI 2.6.0, the release of the `ant` command-line tool dated 2026-11-04, contained two features. The first was support for Microsoft Foundry. The second was an `ids` filter on list workspaces, the operation that lists workspaces. A further filter for that operation, `user_profile_ids`, followed in version 2.17.0 on 2026-12-07.